**How do I tell, in Go, that a file in Claude's Files API never expires? I was going to check `ExpiresAt` for nil.**

Check for the zero time instead of nil. In the Claude API Go SDK, a file that has no expiry reports `ExpiresAt` as the zero `time.Time`. A file uploaded with `ExpiresInSeconds` carries its expiry time in that field.

Make these requests through `client.Files` with no beta header, which needs SDK 1.65.0 or later now that the Files API is out of beta. The old header changes the response: a request that still sends `files-api-2025-04-14` gets the expiry value back only when an expiry is set on the file.